After giving Claude a wrong instruction in a Slack thread, a person has three apparent options: edit the message, delete the reply, or post again. An edit arrives as nothing more than a note, and Claude never learns that a reply was deleted. Posting again works, because replies are what Claude responds to. To retract or change something Claude Tag has already read, state the change in a new thread reply.